**Link to a picture: paste it in the prompt text, or is there a proper type?**

*My database rows have image links. Claude API, C#.*

There is a dedicated type. `UrlImageSource` points an image block at a web address, and you supply the address through its `Url` property. Assign the object to the `Source` of an `ImageBlockParam`, then put your question in a separate `TextBlockParam`:

```csharp
Content = new List<ContentBlockParam>
{
    new ImageBlockParam { Source = new UrlImageSource { Url = "https://example.com/chart.jpg" } },
    new TextBlockParam { Text = "What trend does this chart show?" },
},
```

This fragment sits inside a `UserMessageParam`. The Claude API C# SDK has two other image source types: `Base64ImageSource` for encoded data and `FileImageSource` for a Files API id.